A recipe chat app switches to streaming so that replies appear word by word. Its logger, which used to record how much old conversation the Claude API had trimmed, now inspects the start of the stream and finds nothing to record.

The report comes at the end. Context editing, the beta feature (header `context-management-2025-06-27`) that clears old tool results or thinking blocks server-side, describes its work in `context_management.applied_edits`. For streaming responses, that field is included in the final `message_delta` event, alongside the stop reason and usage:

```json
{
  "type": "message_delta",
  "delta": {
    "stop_reason": "end_turn",
    "stop_sequence": null
  },
  "usage": {
    "output_tokens": 1024
  },
  "context_management": {
    "applied_edits": [
      // ...
    ]
  }
}
```

The developer moves the logging into the handler for that last `message_delta` event and reads the `applied_edits` array there to see which edits were applied to the request.